A block on a directory connector can end up half done in Anthropic's beta Connector Request Blocks API: the members waiting on the connector have been denied, yet the Connector Request Block itself could not be recorded. The fix is to repeat the request. This state is reported as HTTP status 503 with the error code `block_not_recorded`, and its `details` are a `BetaBlockNotRecordedErrorDetails` object containing `error_code: "block_not_recorded"`.